**Q: I run a trivia game where Claude referees, and every single call resends the full rulebook as instructions. Is there some discount for repeating myself this much?**

Yes. The Claude API feature for this is prompt caching, which can reduce costs by up to 90% when you keep sending large context such as a system prompt built around a big document. In the Python SDK, the recommended way to enable it is one top-level argument:

```python
response = client.messages.create(
    model="claude-opus-5-6",
    max_tokens=16000,
    cache_control={"type": "ephemeral"},
    system=rulebook,
    messages=[{"role": "user", "content": "Is this answer allowed?"}],
)
```

There is a condition attached. Caching works as a prefix match, meaning the opening portion of the request has to stay identical between calls. Any byte that changes in that prefix invalidates everything after it, so keep the rulebook text exactly the same if you want the saving.